# Worked example: a wrong tunnel ID on three Docker Compose hosts

A team runs a Claude Enterprise MCP tunnel on Docker Compose with a first host and two hosts added from it. All three have the wrong `TUNNEL_ID`. The tunnel's setup component issued the server certificate and created the certificate authority (CA). The operator has already fixed `.env` on the first host, stored a connect token there, and received a setup token for the correct tunnel from an Owner.

Although only the ID is wrong, the stored domain has to go. In the first host's deployment directory she runs:

```bash
sudo rm data/tunnel-domain
```

Straight afterward she starts setup, pasting the setup token when prompted:

```bash
(
  printf 'Setup token: '; read -rs API_TOKEN; echo
  export API_TOKEN
  docker compose run --rm -T -e API_TOKEN setup </dev/null
)
```

Setup writes its CA and the proxy's server certificate into `data/`, and it keeps a CA already present there. The final log line reads `init completed successfully`. Had she lacked a setup token for the correct tunnel, the whole command would have been `docker compose run --rm -T setup`.

She next applies the change on the first host. On both added hosts she corrects `.env` and, since the ID is new, stores a connect token. Copying the new certificate to those two hosts applies the change on them.

One check remains: if an Owner sees this install's CA fingerprint revoked under **Certificates** on the correct tunnel, she must replace the setup-created CA now and record the old fingerprint for the later comparison and revocation work. The same sequence applies to research preview tunnels only on release 3.0.0 or later.